Product blurbs for a coffee subscription are written in English and turned into Brazilian Portuguese by Claude Sonnet 5.6. A reviewer in São Paulo calls the results correct but stiff. The prompt currently says "localize for our Brazil store" and names no language.

Two prompt changes apply. First, although Claude can detect the target language automatically, explicitly stating the desired input and output languages improves reliability. Second, for greater fluency Claude can be prompted to use "idiomatic speech as if it were a native speaker."

Both fit in the `system` parameter of a Messages API request:

```
The input is in English. Rewrite it in Brazilian Portuguese, using idiomatic speech as if you were a native speaker.
```

The developer can then send the new blurbs to the same reviewer and compare them with the earlier batch.